**Four measurements that a Claude API price list cannot predict**

Per-token rates describe what a Claude model charges for text. An application pays for finished work, so the useful unit is cost per completed task, which counts every turn, failed attempt and retry. Four results from Anthropic's published runs show how far the two measures diverge. The figures are directional and need confirming on the application's own traffic.

The first concerns a larger model at reduced effort, where effort is a setting with levels such as `low`, `medium` and `high` that trades cost for intelligence. On one coding subset, a model whose token prices were double those of the tier beneath it ran at `low` and equaled the lower model at its default effort. The premium per solved task was about 7%, far from double.

The second concerns saturation, meaning that a task set leaves little room for a stronger model to score higher. Claude Fable 5.1 and the model one tier below it both largely saturate that coding subset, and the lower model at default effort matched Claude Fable 5.1 for a fraction of the cost.

The third sits at the bottom of the lineup. On knowledge questions, the smallest Claude model cost a fraction as much per question as the model one tier below Claude Fable 5.1, and its accuracy was markedly lower. It suits high-volume jobs whose outputs can be checked, and it does not suit long agentic loops.

The fourth concerns distribution. In a research run of 20 problems, two problems accounted for 43% of the spend, which shows that the tail absorbs money even when nothing fails. A comparison should therefore use the hardest tenth of the workload. Typical tasks make all models look alike and flatter the cheapest one, while the tasks that the cheap model fails decide the bill.